Most settings for Claude Desktop on third-party (3P) deployments can be delivered in three ways: written into an MDM profile, placed in the local configuration file, or included in the response that a bootstrap server returns to the app. To tell whether a particular key accepts all three, check its labels. A key that carries neither "MDM only" nor "Admin Console only" works with each of these delivery routes.